A developer at a solar-panel installer is converting `curl` calls into something her colleagues can read. She wonders how a request with both simple values and nested objects looks on a command line, and whether every key needs double quotes.

In `ant`, the Anthropic CLI for the Claude API, a scalar request field, meaning a single string or number, maps directly to a flag, as with `--name`. A structured field takes its whole value in one flag, in either of two syntaxes: relaxed YAML, which allows unquoted keys, or strict JSON.

```sh
ant beta:agents create --name "Quote Helper" --model '{id: claude-opus-5-6}'

ant beta:agents create --name "Quote Helper" --model '{"id": "claude-opus-5-6"}'
```

Both commands set `model` on the beta agents resource. Relaxed YAML is quicker to type by hand, while strict JSON suits values copied from existing `curl` bodies. Appending `--help` to a subcommand lists its flags.